**Q: We set `coworkTabEnabled` to `false` in Claude Desktop on third-party (3P), so users should only get Chat from the home screen. Why are their messages starting tasks?**

A: That setting doesn't keep tasks off when Unified Claude is on. In current versions of Claude Desktop, Unified Claude is on by default, and tasks are on with it, even where `coworkTabEnabled` is `false`. While Unified Claude is on, a message sent from the home screen starts a task rather than a Chat conversation, which is the lighter surface for quick questions and drafting. There is one exception that can make behavior look inconsistent across a fleet: on some devices with an earlier version of Claude Desktop, the same home-screen message starts a Chat conversation instead.